**Q: I've been using Confluence's v2 API for pages. Where's the v2 call that tells me which account my token belongs to?**

There isn't one. The endpoint reference for the confluence-api skill, part of the confluence plugin in Anthropic's claude-tag-plugins repository, notes that the Confluence Cloud v2 REST API has no user endpoints yet. User and group lookups go through the older v1 API, which sits under `/rest/api/`.

To see who you are authenticated as, call:

```
GET /rest/api/user/current
```

It returns the authenticated user, and the reference lists it as a sanity check. Send it to your site's `/wiki` root, such as `https://your-domain.atlassian.net/wiki`, like any other Confluence request.